**Filling in the version and beta values**

A contractor named Sofia has inherited a half-finished integration. The code that renames a credential store has two header lines with placeholder text, and nobody left a note about what belongs there.

The store is a vault, which the Claude API's Managed Agents beta uses to hold credentials for agents during sessions, and the call is Update a Vault, `POST /v1/vaults/{vault_id}`. The reference examples for this endpoint send a beta header naming Managed Agents together with a version header:

```bash
-H 'anthropic-version: 2026-10-21' \
-H 'anthropic-beta: managed-agents-2026-04-01' \
```

The same two values appear in the examples for the direct Claude API, for Claude Platform on AWS, and for Google Cloud (Anthropic managed). Sofia replaces the placeholders with these values so that her request matches the documented examples.